**Parallel is faster, so I figured my Claude Managed Agents agent should use a workflow run for every request. Any downside?**

Cost. A workflow run is a background program that runs many agents and combines their results, and every one of those agents uses tokens. Keep runs to the tasks that need them. In Managed Agents (beta), the agent decides when to start a run, and you steer it by naming both the tasks in your domain that call for one and the small tasks it should handle itself. A contract-review system prompt does it like this:

```text
You review contracts. When you're asked to review more than a few contracts, start a workflow run that reads them in parallel and combines the findings. Review one or two contracts yourself, without a run.
```

Dynamic workflows need the `multiagent_20261001` type, which Amazon Bedrock lacks.